**Claude availability in South Asia**

Claude can be accessed in seven South Asian countries, namely Bangladesh, Bhutan, India, the Maldives, Nepal, Pakistan and Sri Lanka. Each has an entry on the list of supported locations for Anthropic's AI assistant. The Claude Help Center publishes that list of places where access is offered.